**Sequential work in Claude for M365 cross-app mode**

Cross-app mode in the Claude for M365 add-ins has Claude work on open files in sequence when a task involves Excel, PowerPoint, Word, or Outlook. As a result, a change meant for another app may not be visible yet while Claude is busy. When changes aren't appearing, let Claude finish its current action and then check the target file. The mode is available on Pro, Max, Team, and Enterprise plans when signed in with a Claude account directly.